**A homemade archive is not the setup step**

For a port scheduling tool built on Claude Fable 5.2, a developer wrote middleware that copies each prompt and reply into the company's cloud bucket. The company has since been found eligible for Enterprise Frontier Safeguards (EFS), and the developer assumes the middleware handles the storage side.

EFS, the beta Zero Data Retention offering on Claude Platform, calls for setting up customer-owned storage. This is a bucket in the organization's own cloud account that receives Sealed Safety Data: prompts, responses and model reasoning, encrypted in Anthropic's format and unreadable by the team. A workspace on Anthropic-managed storage isn't on EFS.

The developer follows the EFS setup guide for the platform in use. The cloud provider bills the storage as usual. EFS is not HIPAA-eligible, so protected health information must not be sent to that workspace.